The founder of a small bike rental company wants a voice assistant that starts talking right away, but every call eats into a thin margin. A cheaper Claude API model may be enough.

In the phone line eval of the Claude Cookbook on latency optimization (November 2, 2026), the option for tight budgets was Sonnet 5.5 at medium effort with bigger pages, meaning tools return long results in larger chunks. It matched the 0.65-second p90 time to first token of the top pick, Opus 5.5 at low effort with fast mode, at about a quarter of the price ($0.0175 against $0.0689 per task) and 95.9% accuracy.

The trade-off was the complete answer: its p90 time to last token was 5.1 seconds longer (11.1 against 6.0 seconds), so a caller waits longer to hear everything. The workload was synthetic, so her numbers may differ.